To read a list of vaults into a Terraform configuration, the Anthropic Terraform provider (`anthropics/anthropic`) offers a data source that needs no required arguments. A configuration may set `betas`, `include_archived` or `max_items`, or leave all three out, and the vaults come back as objects in the read-only `items` list. That data source is named `anthropic_beta_vaults`. Because the provider is in public beta, later releases may bring breaking changes that require updates to a configuration.

```hcl
data "anthropic_beta_vaults" "example" {
  include_archived = false
  max_items        = 0
}
```